**Doesn't every Claude model take `thinking.type: "enabled"`?**

*I've always switched on thinking that way and assumed the setting would carry over to whichever model I move to next.*

It doesn't carry over everywhere. On the Claude API, `thinking.type: "enabled"` is the setting for extended thinking, and only two groups accept it: Claude 4.6 and earlier models, and Claude Mythos Preview. Check that your target model belongs to one of those groups before you reuse the setting.

Keep it distinct from adaptive thinking, which is written `thinking={"type": "adaptive"}` in the Python SDK. The difference matters for prompt caching too: a `max_tokens: 0` cache pre-warm can carry the adaptive setting, while the API rejects `max_tokens: 0` together with `thinking.type: "enabled"`.